The `TelemetryDestination` object in the example 200 response of the Claude API's Update a Telemetry Destination endpoint has these top-level fields: `id`, `type` (`"telemetry_destination"`), `created_at`, `updated_at`, `display_name`, `endpoint_url`, `header_names`, `state`, `workspaces`, `traces` and `delivery_health`.

```json
{
  "id": "id",
  "created_at": "2019-12-27T18:11:19.117Z",
  "delivery_health": {
    "traces": {
      "last_error": "last_error",
      "last_error_at": "2019-12-27T18:11:19.117Z",
      "last_success_at": "2019-12-27T18:11:19.117Z"
    }
  },
  "display_name": "display_name",
  "endpoint_url": "endpoint_url",
  "header_names": ["string"],
  "state": {"type": "enabled"},
  "traces": {
    "content_mode": "metadata_only",
    "enabled": true,
    "endpoint_url": "endpoint_url",
    "max_content_bytes": 0
  },
  "type": "telemetry_destination",
  "updated_at": "2019-12-27T18:11:19.117Z",
  "workspaces": {"type": "all"}
}
```

The values shown are sample placeholders for an organization's OpenTelemetry export target.